**Q: What does my application owe a Claude Managed Agents session once async tools are on? Just reading the stream?**

A: More than reading. Your client has to answer each tool call that waits on you, and it has to do so when that call's event arrives.

"Waits on you" has a specific meaning for async tools (beta). A call is in that state while it needs one of these:

- a confirmation from your application,
- a result from your application, or
- in a self-hosted sandbox, a confirmation or result from your worker.

If you wrote your client before enabling async tools, check whether it answers such calls as their events come in. It might need an update, so review it before you create sessions with `async_tools` set to `{"type": "enabled"}`.